**Q: My conflicts check is basically my memory and a look through my client list. Am I right that the litigation-legal cold-start interview will just record that rather than treat it as a problem?**

Yes. On its solo path, the `/cold-start-interview` skill in Anthropic's claude-for-legal litigation-legal plugin asks how you run conflicts clearance, and it anticipates an answer like yours. It notes that a solo practitioner's version is usually informal, "memory + a client list check," and says that this is fine. Claude's instruction is to capture the process as it is. The question sits in Section S3, which covers office management and landscape for solo users.